**Rendering code should not assume every text block is cited**

Code that prints only the first text block of a reply can show a partial answer once `search_result` blocks with citations enabled are in a Claude Messages API request. A supported model such as `claude-opus-5-6` returns the answer as a series of `text` blocks. Some rest on your search results, and others are linking phrases like "To set this up from scratch, you'll need to ". A renderer should walk all of them and allow for the linking ones having no citation field. What marks a supported block is its `citations` array.